A graduate student on a multi-user Linux server couldn't launch Claude Code, and the folder blocking her belonged to someone else:

```text
Temp directory /tmp/claude-501 is owned by uid 502, expected 501. Refusing to use it — another user may have pre-created it. Set CLAUDE_CODE_TMPDIR to a directory you control, or ask an administrator to remove it.
```

On macOS and Linux, Claude Code refuses a private temp directory whose owner differs from the expected user ID, since another user may have created it in advance. She doesn't need to touch that folder. She sets the `CLAUDE_CODE_TMPDIR` environment variable to a directory she controls, leaves the refused path alone, and starts again:

```bash
export CLAUDE_CODE_TMPDIR="$HOME/mytmp"
claude
```

The same override also works for Claude Code's other temp directory failures: a full volume, a used-up quota, a path that is not a directory, or one that is not readable.